Tomasz, a contractor, has his C++ bot authenticating with a JWT token. He now needs it to enter a meeting and is unsure which fields to fill in.

The Zoom plugin's troubleshooting guide for the Zoom Meeting SDK on Windows shows a join pattern. The user type `SDK_UT_WITHOUT_LOGIN` is required for JWT auth. The meeting details go into a `JoinParam4WithoutLogin` struct, where `psw` stays empty if there is no password and `vanityID`, `customer_key` and `webinarToken` are `nullptr`. That struct is assigned to `joinParam.param.withoutloginuserJoin` before `Join` is called.

```cpp
JoinParam joinParam;
joinParam.userType = SDK_UT_WITHOUT_LOGIN;  // REQUIRED for JWT auth

JoinParam4WithoutLogin withoutLoginParam;
withoutLoginParam.meetingNumber = 1234567890;  // Your meeting number
withoutLoginParam.userName = L"Bot User";
withoutLoginParam.psw = L"meeting_password";  // Empty if no password
withoutLoginParam.vanityID = nullptr;
withoutLoginParam.customer_key = nullptr;
withoutLoginParam.webinarToken = nullptr;
withoutLoginParam.isVideoOff = false;
withoutLoginParam.isAudioOff = false;

joinParam.param.withoutloginuserJoin = withoutLoginParam;
meetingService->Join(joinParam);
```

Tomasz replaces the example number, name and password with his own.